One hour is a workable access token lifetime for a connector that Claude signs users in to automatically. Expiry doesn't interrupt the user: Claude presents a fresh signed JWT, called an identity assertion, to the authorization server and trades it for another access token with no user interaction. This renewal is part of Enterprise Managed Auth, the feature that Claude calls auto-connect on Team and Enterprise plans.